**Q: Raising a room rate for just a few nights is a price update in the commerce-agents merchant agent, not a promotion, since it's going up. Right?**

That's mistaken. In Anthropic's pricing-promotions skill, the scope of a move chooses the tool, not its direction. A move limited to particular dates or nights uses `stage_promotion`, and that includes a price lift. `stage_price_update` is for moving the base price from now on. The skill also covers the case where the operator directs a move but has given no dates yet. Claude is told to treat it as a price update, stage it now with the assumption written in its note, and offer to convert it into a date-bound promotion once the dates are in hand.